A freelance infrastructure engineer has fixed a small bug in the Anthropic Terraform provider and opens her first pull request against the GitHub repository anthropics/terraform-provider-anthropic. A bot leaves a comment about a legal agreement, and she wonders whether she can ignore it.

She cannot. Anthropic requires every contributor to sign its Contributor License Agreement (CLA) before a contribution to the provider can be accepted. The comment comes from the CLA bot, which prompts contributors on their first pull request. To sign, she replies to the bot's comment on that pull request.

The requirement applies once per contributor. After signing on this first pull request, she does not have to sign again when she sends later changes to the provider.